`getUserNumberCampaignOptStatus` is the Zoom Phone API operation that lists a user's opt statuses of phone numbers. It sits under the SMS Campaign tag in the Phone reference of the partner-built Zoom plugin. Its path begins with the singular `/phone/user/`, which differs from the plural `/phone/users/` found in the Users-tag endpoints and the user SMS session endpoints.

```
GET /phone/user/{userId}/sms_campaigns/phone_numbers/opt_status   getUserNumberCampaignOptStatus
```